The `name` parameter of the beta Update a Memory Store endpoint for Claude Managed Agents on Amazon Bedrock affects more than the store's label. A memory store, the named container for agent memories, has a directory under `/mnt/memory/` in a session. Once `name` has been changed with `POST /anthropic/v1/memory_stores/{memory_store_id}`, sessions created after the change use the new name for that directory.